**How to review your giving at tax time with Daffy MCP**

Daffy MCP is a plugin for Claude that connects to Daffy, a donor-advised fund. These steps cover looking back over your giving and exporting a statement.

**1. Check that you can use it.** You need a Daffy account (daffy.org). The plugin is offered to Daffy members in the US.

**2. Use your normal login.** According to the plugin's Claude marketplace listing, everything runs through your existing Daffy account with the login you normally use.

**3. Pull up your donations.** Ask Claude for donations by year or by charity, for example, "Show my donations from last year."

**4. Review your contributions.** Contributions are what you added to the fund. The listing names them separately from donations.

**5. Export a fund statement.** Ask for the statement as CSV, an export that the listing mentions for tax time.

**What the plugin contains.** Daffy MCP has eight tools. Three carry names that match the steps above: `list_donations`, `list_contributions` and `get_statement_csv`. The other five are `cancel_donation`, `get_charity`, `get_fund_balance`, `get_portfolio` and `search_charities`.

**What the read-only statement covers.** The listing's wording is "Read-only questions never change anything." That sentence is about read-only questions specifically, and the tool list also includes `cancel_donation`.